The message fragment `` `tool_result` blocks must come before other content `` belongs to a 400 `invalid_request_error` from the Claude Messages API. It reports an ordering problem around a late result, which is a `tool_result` block sent for an async tool call after that call was first answered with `status: "running"`. The API raises the error when some other content is positioned ahead of the late result, and it does so before calling Claude. Batch processing doesn't support async tools: in a batch, a request with the wait tool or a `status` field on a `tool_result` ends with an `errored` result instead of a 400.